A workload identity federation rule for the Claude Security Plugin's GitHub Action covers one repository, so each repository gets its own rule in the Claude Console. The GitHub organization field takes the owner, and Organization numeric ID takes `<owner-id>`, the owner's numeric ID. Repository holds the name alone and must never be blank, since a blank value matches every repository of the owner. Branch / ref stays empty. Allowed events is set to Any event, because the default, Only push, refuses pull requests.